Two days before a product launch stream, a support agent keeps hearing from guests who say that no message ever reached their inbox, and he wants to check what went out. The Zoom Events API has two email operations, both of them GET requests. The Events reference in the partner-built Zoom plugin, part of Anthropic's knowledge-work-plugins repository, lists them as follows:

```
GET /zoom_events/events/{eventId}/email_types                            listEmailTypes
GET /zoom_events/events/{eventId}/email_types/{emailTypeId}/send_status  listEmailSentStatuses
```

The first, `listEmailTypes`, lists the email types of an event. The second, `listEmailSentStatuses`, lists the sent status of event emails, and its path takes an `{emailTypeId}` as well as the `{eventId}`. A tool built for the agent would call the `send_status` path for the email type that guests are asking about. The Emails tag contains no POST, PATCH or DELETE operation.